**We're building a SaaS product on Zoom. With user authorization, does my app get one token that covers all my customers?**

It doesn't. According to the OAuth guide in the partner-built Zoom plugin (Anthropic's knowledge-work-plugins repository), User Authorization OAuth issues per-user tokens: every user who authorizes your app gets a separate access token and refresh token. The flow is user-controlled, since each person grants access to their own Zoom account.

Those tokens can be refreshed for as long as the user's refresh token stays valid. The guide doesn't promise a fixed lifetime for it; it says the lifetime varies and that about 90 days is common. The single account-wide token in the guide belongs to Server-to-Server OAuth, which is meant for backend automation on your own account.